After a billing problem paused one of her team's code scans, a platform engineer wants confirmation that it was resumed, and by whom. The Compliance API activity feed holds that record for Claude Code Security:

```
GET /v1/compliance/activities?activity_types[]=claude_code_security_scan_run_updated
```

The call returns `ClaudeCodeSecurityScanRunUpdated` objects. Each records that a single scan run was archived, unarchived, or resumed after a billing pause. The `action` field gives the state change and is one of `"archived"`, `"created"`, `"migrated"`, `"resumed"`, `"unarchived"` or `"unspecified"`. She looks for `"resumed"` and reads `actor`; on a resume, `scan_id` is the paused scan.

This activity covers one run. Changes to a whole scan project, such as archiving the project or lifting a billing pause on it, are recorded separately as `claude_code_security_scan_project_updated`.